**Credentials for Delete Plugin**

Delete Plugin, the Plugins API endpoint `DELETE /v1/organizations/plugins/{plugin_id}`, accepts an Admin API key that carries the `write:plugins` scope. In a curl request the key goes in the `Authorization` header as a bearer token:

```bash
-H "Authorization: Bearer $ANTHROPIC_API_KEY"
```

The Plugins API is open to Claude Enterprise organizations only. Claude Platform (Claude Console) organizations and organizations with HIPAA readiness enabled cannot use it.